Back from two weeks of leave, Jamal, a sales manager, found a Slack message from Claude that read "Your Claude connection expired". He pressed its button, but the link behind it had itself expired while he was away. He wondered whether he needed to ask IT for help.

Claude Tag improved this message in Claude Code 2.1.334, dated December 1, 2026. Pressing Reconnect Claude account after the link had expired could also get you a private reply with a new link.

For Jamal, the step is to press Reconnect Claude account on that message even though it is old, then look in Slack for a private reply from Claude and use the new link in it. The reply was described as something the button can produce, so it isn't guaranteed on every press.